Instead of keeping on-call notes in a second terminal window, a site reliability engineer wants to type a command in Claude Code and see them next to the conversation.

That calls for a mod, a Claude Code plugin with JavaScript hooks, that opens a pane: a sidebar in a wide fullscreen terminal, or a framed region above the prompt otherwise. The pane appears when the mod calls `$.ui.open` with an `id` of its choosing. Opening draws nothing by itself. Claude Code then fires `ui.render`, and the hook filters on `{ component: 'Pane' }` and checks that `e.requestId` is its own `id`:

```javascript
on('session.start', async ($, e, next) => {
  await $.command.register({ name: 'oncall', description: 'Open on-call notes' })
  return next(e)
})

on('command.run', { command: 'oncall' }, async ($) => {
  await $.ui.open({ id: 'oncall' })
  return {}
})

on('ui.render', { component: 'Pane' }, async ($, e, next) => {
  if (e.requestId !== 'oncall') return next(e)
  const { Text } = $.ui.resolve(e)
  return Text({ children: ['Primary: Dana'] })
})
```

If another mod already has a pane open with that `id`, the open call rejects.